**A teammate told me the December 2026 Microsoft 365 additions in Claude Desktop on third-party (3P) are the same for everyone, and that I just pick the ones I want myself. Is she right?**

She is mistaken about who chooses. In Claude Desktop on third-party (3P), which sends model inference through a provider the organization configures, the organization's admin makes that decision. The admin uses the scope setting of the built-in Microsoft 365 connector to choose which additions users can use. The additions announced on Dec 10, 2026 are SharePoint lists and HTML pages, OneNote, sharing links, and a coworker's contact details in people search. If one of them is unavailable to you, your admin is the person who controls that setting.